An orchestra's outsourced IT provider delivers a monitoring coverage sheet with a row marked "covered": an alert that fires if Claude's Security posture page is disabled or enabled again. The alert is a detection rule over the Activity Feed of Claude's Compliance API, running in a security information and event management (SIEM) system.

That row overstates the coverage. The Activity Feed does not record each time the Security posture page is turned off or on, so a detection rule should not be relied on to detect it. The rule can stay silent even though the page was switched.

The feed does carry `org_security_control_attestation_updated` activities, which log changes to attestations, the values that an organization records for its security controls. Those activities have gaps too, so the sheet should not treat a lack of activities as a sign that nothing changed.